**One list of role names, three separate sets**

A developer maintaining an access-sync tool for a chain of cooking schools keeps a single list of allowed role names. The tool must handle a Claude Console organization, a Claude Enterprise (claude.ai) organization and the Console organization's workspaces, and the one list keeps offering values in the wrong place.

Claude Platform has three distinct sets, so the tool needs three lists:

- Claude Console organization roles: `user`, `claude_code_user`, `developer`, `billing` and `admin`.
- Claude Enterprise organization roles: a different set, from which the API can assign only `user` and `managed`.
- Workspace roles: `workspace_user`, `workspace_developer`, `workspace_admin` and `workspace_billing`.

The tool should pick the list by target. For the Enterprise organization its dropdown shows two choices, and a workspace membership uses a name with the `workspace_` prefix, such as `workspace_developer` in place of `developer`.